**I'd like to reuse last month's coordinator as a worker under a new one in Claude Managed Agents (beta). If I set `workflows: {"type": "disabled"}` on it first, it counts as a plain agent again, right?**

No, disabling workflows doesn't change that. The check is on whether the rostered agent has `multiagent` set at all. If the new coordinator's roster (the agents it can delegate to) includes an agent with its own `multiagent` field, the create or update request fails validation. That holds for either `multiagent` type, and it holds even when that agent's workflows are disabled.

The reason is that only the session's coordinator delegates, so depth beyond 1 isn't allowed. Every worker on the roster has to be an agent without `multiagent` set.